# Worked example: letting `gh` write to one repository in OpenShell

Suppose an agent in an NVIDIA OpenShell sandbox runs `gh` to update a file in NVIDIA/OpenShell and receives `policy_denied`. Following OpenShell's Policy Advisor guide (v0.1.2), it first reads the denial body, treating `layer`, `method`, `path`, `host`, `port`, `binary`, `rule_missing` and `detail` as evidence. It fetches `/v1/policy/current` from the policy API at `http://policy.local`, and turns to `/v1/denials` if the body was incomplete.

Next comes the narrowest rule: exact host, exact port, exact binary when known, exact method and the smallest safe path. The agent sends it to `POST /v1/proposals` as an `intent_summary` with one or more `addRule` operations, each holding a complete `NetworkPolicyRule`:

```json
{
  "intent_summary": "Allow gh to update repository contents in NVIDIA/OpenShell only.",
  "operations": [
    {
      "addRule": {
        "ruleName": "github_api_repo_contents_write",
        "rule": {
          "name": "github_api_repo_contents_write",
          "endpoints": [
            {
              "host": "api.github.com",
              "port": 443,
              "protocol": "rest",
              "enforcement": "enforce",
              "rules": [
                {
                  "allow": {
                    "method": "PUT",
                    "path": "/repos/NVIDIA/OpenShell/contents/**"
                  }
                }
              ]
            }
          ],
          "binaries": [
            {
              "path": "/usr/bin/gh"
            }
          ]
        }
      }
    }
  ]
}
```

The 202 reply accounts for this single operation in one of two arrays. An accepted operation yields an ID in `accepted_chunk_ids`; a refused one yields an entry in `rejection_reasons`, meaning the gateway turned it down before human review and the agent must fix and resubmit it before waiting on anything else.

With an accepted ID saved, the agent tells the developer what it proposed and calls `GET /v1/proposals/{chunk_id}/wait?timeout=300`. If the answer is `approved` with `policy_reloaded: true`, it reruns the `gh` command. Another `policy_denied` sends it back to the denial, since the rule may not match, and any other failure goes to the user. With `policy_reloaded: false`, it waits once more using `timeout=30` and reports to the user if the value has not changed.